Doctolib introduced Claude Code in two steps: a pilot with 30 engineers, followed by a rollout to its whole development team. Anthropic's case study of the healthcare company reports that engineers self-onboard in under five minutes from VS Code, JetBrains or the command line. At setup, every engineer pulls a shared repository of prompts, custom commands and subagents that Doctolib's platform team maintains.